# Worked Example: Moving a Running Agent onto the commerce-agents Packages

Suppose a team already runs a shopping agent and wants it on the packages in Anthropic's anthropics/commerce-agents repository. They use commerce-builder, the repository's Claude Code plugin.

A developer installs it first. The marketplace command accepts either the repository name or the path of a local clone; this team uses the name:

```bash
claude plugin marketplace add anthropics/commerce-agents
claude plugin install commerce-builder@claude-commerce-agents
```

Since an agent is already running, the plugin's path begins with `/review-commerce-agent` rather than `/scaffold-commerce-agent`, which a new project would run before wiring the backend methods it stubbed. The review maps the team's agent and sets it against the reference row by row. The developer chooses some rows, and the command converts those.

Flows come second. For each flow in the team's v1 index, the developer runs `/add-commerce-flow <flow>`. A single run adds one shopping or merchant flow: the flow's skill is copied in, the tools it calls are wired, and its first eval cases are written.

Third, `/author-commerce-evals` builds the eval suite. The team gets a runner, the first ten cases written against their own catalog, and a replay gate for CI (continuous integration). A week later the developer edits the agent's prompt, so the team re-records, as the plugin's path requires after any prompt, skill or runtime change.

The fourth and last step is deployment, which the team carries out according to `docs/deployment.md` in the repository.